**A small model of the machine**

Claude Academy's AI Capabilities and Limitations course does not define fluent AI use as memorizing every failure mode. It asks the learner to hold a small, clear mental model of the machine. When something goes wrong, a person with that model can recognize which kind of wrong it is and respond accordingly.

The model has two parts. First, it treats four properties of AI as continuums, meaning ranges along which a given task can be placed. Second, it treats characteristic failures as intersections of those properties. A person diagnosing a poor output therefore asks which properties are meeting in that task, and does not need to search a long catalog of known errors for a match.

This picture leads to what the course calls calibrated trust. Calibrating trust takes two moves: locate the task on each property's continuum, then match verification habits and context habits to where the task sits. Two tasks given to the same AI system can land in different places, and so they can call for different checking and different context.

The course also addresses how long this model stays valid, since AI models will keep changing. Its answer separates shape from boundaries. The shape of the four properties stays stable and remains useful. The exact boundaries, where the lines sit, keep moving as models improve. For that reason the course tells learners to keep testing the edges of what a model can do.